**Our offboarding runbook says "archive the vault and the secrets are gone." We wrote it for hosted Claude Managed Agents and now run our own server. Still accurate?**

That line needs a rewrite. It holds on the hosted service, where archiving a vault or a credential purges its secrets. A self-hosted server doesn't guarantee it, and a secret can survive in two cases.

One is a failed deletion in your secret manager. The archive or delete request succeeds anyway, so add a step to check the server's log for a failed removal with the credential's ID and delete that secret by hand.

The other is a secret manager that retains deleted secrets. AWS Secrets Manager and Azure Key Vault both let you recover a deleted secret until its recovery period ends.